When a Claude Code session is waiting on a decision, the user can answer inline and the session resumes, all without leaving the list of sessions. Selecting any session in that list also gives a peek at its last turn. Both abilities belong to agent view, which Anthropic added to the Claude Code CLI in May 2026.